**From template to first formula: the order of work in Anthropic's lbo-model skill**

The lbo-model skill, part of the model-builder agent plugin in Anthropic's financial-services GitHub repository, guides Claude through completing leveraged buyout (LBO) templates in Excel. Its instructions put several stages ahead of the first formula.

**Stage 1: Clarify requirements.** Claude is told to examine the template's structure and to ask the user whenever the structure, the calculation methods or the requirements are ambiguous. It also confirms key assumptions. Formula work starts only after the template is understood.

**Stage 2: Analyze the template.** This phase has six steps:

1. Map the structure, noting which sections feed into others.
2. Understand the timeline: which columns are which periods, whether a "Closing" or "Pro Forma" column exists, and where projections start.
3. Identify input cells versus formula cells.
4. Read row labels carefully instead of assuming.
5. Check for existing formulas.
6. Note template-specific conventions such as sign conventions, subtotal structures and separate tabs.

Steps 3 and 5 carry standing rules. Color coding, borders or shading that mark inputs and formulas are to be respected. Some templates arrive partially filled, and working formulas stay in place unless the user specifically asks for them to be overwritten.

**Stage 3: Fill cell by cell.** Each cell that needs a formula goes through a three-step hierarchy. The template comes first: an existing formula, a comment or note, the row and column labels, or a pattern in neighboring cells. The user's instructions come second: specified methods, stated assumptions and special requirements. Standard LBO modeling conventions apply only when neither of those specifies the calculation. In that case Claude is to document any assumptions, and to ask the user if it is genuinely uncertain.